**Q: I want Claude to put the cursor over a menu item without clicking it. What should I look for in the Messages API browser toolset, and do I need pixel positions?**

Look for the `hover` action, which moves the cursor to a coordinate or an element without clicking. Pixel positions are one option, but they aren't required. The `target` in `BrowserHoverInput` is a `BrowserClickTarget`, the same type that `left_click` uses, so it accepts either form.

With an element reference from a prior `read_page` or `find` result:

```json
{"target": {"type": "ref", "ref": "ref_7"}}
```

With a viewport coordinate, measured in pixels from the left and top edges:

```json
{"target": {"type": "coordinate", "x": 200, "y": 80}}
```

An optional `tab_id` is the only other field.